**Q: Vendors send us agreements in all sorts of ways, sometimes as an attachment and sometimes as a link. How do I hand one to the Legal Productivity Plugin for review, and will it know which party we are?**

A: Use this command from the Legal Productivity Plugin in Anthropic's anthropics/knowledge-work-plugins repository:

```
/review-contract
```

It accepts the contract in three forms: a file upload, a URL or pasted contract text. It learns which party you are by asking. The command requests context covering your side of the deal, the deadline and the focus areas. The README's sample answer is "We are the customer, need to close by end of quarter, focus on data protection and liability". It then reviews the contract clause by clause against your configured playbook of standard positions.